**Nothing in my system prompt demands sign-off, yet my Claude Fable 5.2 agents keep requesting approval. Where is that coming from?**

Look beyond the system prompt. Cautious instructions can accumulate from past sessions in memory, notes and instruction files, and Claude Fable 5.2 may follow them closely enough to ask for approvals it doesn't need. In early testing, Anthropic saw this mostly when several agents worked together.

The fix is to remove outdated instructions from the agent's context. For example, a stored note such as "never retry" should be deleted once it stops being relevant. Make these removals in new conversations only, and keep your own confirmation step for risky or irreversible actions.